A cloud architect was asked by a colleague why a licensed European bank would pick one AI model over another, and through what route it could run it. N26 offers a documented answer in Anthropic's customer story. The bank selected Claude for two capabilities: advanced reasoning and multimodal abilities. These proved essential for the sophisticated decision-making that financial processes require. The route mattered as well. Claude was available through AWS Bedrock in Europe, and according to the story that availability gave N26 the regulatory compliance, security and scalability it required as a fully licensed bank. The architect could therefore give a two-part reply: the model's reasoning and multimodal strengths explained the choice of Claude, and AWS Bedrock in Europe met the bank's requirements as a licensed institution.